`sessionRetentionHold` (Suspend session deletion) is a Claude Desktop setting for third-party (3P) deployments that v4.16336.0 (2026-11-03) deprecated. It was set to be ignored from 12:00 PM PT on December 17, 2026, when retention periods permanently delete the idle sessions it kept. To keep those sessions, first set all three retention periods to 3650 days where they are set, and in each per-group policy that sets one of them. Remove the key once devices have the new periods.